"Stop" names a halt of the agent in Claude Managed Agents sessions that use async tools (beta). Its causes include the budget, a refusal, and many errors. A stop acts on the agent and usually leaves its scripts open. Scripts are the short programs the agent writes to call tools, and one is open until the server ends it or until its code has completed with every call holding a result.